"Claude for the financial industry" is a guide from Anthropic whose foreword sets out three things the guide does. It walks through each Claude product, it offers customer examples drawn from across the financial industry, and it gives tips on how to roll out Claude inside a firm.